**Self-test: three situations with Claude API tools**

Decide on an answer for each situation before reading the explanation.

**1. A museum's chatbot must answer "What have researchers recently learned about Roman concrete?" and show visitors its sources. Which tool fits?**

The web search tool. On Claude Platform it both searches the web and cites the results, so it covers the lookup and the attribution. A minimal definition looks like this:

```json
{
  "type": "web_search_20250305",
  "name": "web_search"
}
```

The API runs the search itself. The response shows a `server_tool_use` block for the call and a `web_search_tool_result` block for the outcome, paired by `tool_use_id`.

**2. A curator supplies the URL of today's exhibition calendar and wants Claude to work from the page as it stands now. Which tool puts that content in front of Claude?**

The web fetch tool. Given specific URLs, it retrieves and reads their content, and Claude's context is augmented with live material from the web. One caution applies: when Claude fetches from a site, that site's publisher might retain any parameters passed in the URL. This holds even when web fetch runs in a configuration eligible for Zero Data Retention (ZDR).

**3. An engineer plans for Claude to tally visitor counts with the code execution tool and asks which languages to expect. What is the answer?**

Python and Bash. Those are the two kinds of code that the Claude Platform code execution tool runs, and both run inside its sandboxed container. The tally could be a Python script, with Bash commands handling the files around it.